**Checklist: running a Claude Enterprise MCP tunnel on several Docker Compose hosts**

Use this list when a Docker Compose install of the tunnel stack uses the setup token certificate option and has grown past one host.

1. **Know which host renews.** Server certificate renewal happens on the first host only, following the daily schedule from setup. Added hosts do not renew.

2. **Know what renewal does.** Once the server certificate has 30 days or less left, the daily run signs a new one with the install's certificate authority (CA). No token or API call is involved, and that install's proxy does not have to be restarted.

3. **Distribute the result.** Copy each new certificate from the first host to every added host.

4. **Read the date on every host.** The server certificate's expiry date is in your install. From the deployment directory on each host, run:

   ```bash
   sudo openssl x509 -in data/tls.crt -noout -enddate
   ```

5. **Track the CA separately.** Renewal does not check when the CA expires. With a setup token, that date is on the tunnel's page, and the CA that setup created has to be replaced before it.

6. **Line up an Owner.** The tunnel's page is opened by an Owner or Primary Owner, from **Organization settings > Tunnels** in claude.ai (https://claude.ai/admin-settings/tunnels). That page also holds **Revoke**, in the three-dot menu of each connect token and each CA.

Steps 1 to 4 also hold when the install uses your own CA. They do not apply with your own server certificate, which you renew yourself.